A research engineer studies how his data-cleaning agent works through problems, so he wants a complete copy of the conversation before old messages get condensed. He would also like to condense the history himself between two phases of the job.

The Claude Agent SDK covers both needs. Compaction is the step that replaces older messages with a summary. The `PreCompact` hook, a callback that fires before that step, runs custom logic such as archiving the full transcript. It receives a `trigger` field with the value `manual` or `auto`, which he can store alongside each archive.

To compact on demand, he sends `/compact` as a prompt string. Commands sent this way are ordinary SDK inputs, so he sends it like any other prompt once the first phase ends.